After reading that one of his custom commands took a large share of the week's tokens, a game developer asks the obvious next question: what should he change in how he uses Claude Code?

Anthropic's session-report skill, in the anthropics/claude-plugins-official repository, puts the answer at the bottom of its HTML usage report. The template has a block marked `<!-- AGENT: optimizations -->`, and the skill tells Claude to fill it with 1–4 suggestions, each in a `<div class="callout">` element. Each suggestion is tied to specific rows of the data rather than being general advice. The skill's own example reads: "`/weekly-status` spawned 7 subagents for 8.1% of total — scope it to fewer parallel agents".

While adding these callouts, Claude is told not to restructure the existing sections of the page.